Self-hosted environments are a Claude Code feature that Anthropic announced in public beta on Aug 6, 2026. A self-hosted environment lets an organization run its Claude Code sessions on its own compute instead of on Anthropic's infrastructure. The announcement carried the headline "Run Claude Code sessions on your own compute" and listed Team and Enterprise as the eligible account types.